**Customer-managed encryption keys and import into Claude Desktop on 3P**

Customer-managed encryption keys on a claude.ai organization block the **Sign in to claude.ai** option in the import wizard of Claude Desktop on third-party (3P): the organization's members can't import that way. Some of these organizations can still export from claude.ai, and their members can then choose the downloaded file in the wizard. That route works only if the administrator hasn't set `allowedOrganizationUuids` under `claudeAiImport`, because the setting turns the file option off.